**We built an agent on Claude Platform. Can Anthropic host it for us?**

Yes, through Claude Managed Agents. It runs any agent built on Claude Platform, Anthropic's API, as a service hosted by Anthropic, with long-running sessions, scoped permissions and full execution tracing. Anthropic's Claude Science product guide lists platform and scientific computing teams as its primary users in life sciences. The guide's example is a Literature Surveillance agent that monitors PubMed and ClinicalTrials.gov for competitive readouts across a portfolio, deployed as a managed service with scoped database access and audit tracing.